**Q: Our Claude Managed Agents agent never talks to strangers. It only reads our repo files and MCP results. So there's no untrusted input, correct?**

Not necessarily. For Claude Managed Agents (beta), untrusted input means any text someone outside your team can write. That covers webpages, search results, support tickets, emails, repository files, uploads, MCP server results, custom tool results carrying outside text, and end-user messages you relay. Both of your sources appear on that list.

The risk is that such text can tell the agent to use a powerful tool it holds. Powerful tools are `bash`, `write`, `edit`, `web_fetch`, `web_search`, MCP and custom tools that write or send data, and any tool using a credential. Whenever an agent reads outsider-writable text, check which of those tools and credentials it has.